**Feedback triage: which complaints call for adjusting Claude's thinking?**

A product team runs an analytics assistant on Claude Opus 5.6 (`claude-opus-5-6`) through the Messages API with adaptive thinking. Thinking is the reasoning Claude does before it answers; adaptive means that the amount fits the request, from little or none on a single-fact question to a great deal on a tricky bug. Seven pieces of feedback arrived this week.

| Feedback | Adjust thinking? | Reason |
|---|---|---|
| "How did it arrive at that forecast?" | Yes | Wanting to see how Claude reached an answer is a reason to adjust. |
| "Hard questions get thin replies." | Yes | Shallow answers to hard questions are a reason to adjust. |
| "Routine lookups cost too much." | Yes | The team pays for more reasoning than those requests need. |
| "During long agent runs I can't tell what is going on." | Yes | Users of long agent tasks lack visibility. |
| "Great answer, I just want the same thing sooner." | No | Fast mode is the feature for having the same response written sooner. |
| "It doesn't know the contents of our new price list." | No | Thinking adds no facts. |
| "The summary widget works well and the bill is fine." | No | The default already fits. |

The price list ticket belongs to whoever owns the prompt and tools, because Claude draws only on the prompt, tool results and its training, however long it thinks.

The widget needs no change. Under the default, Claude thinks when a request calls for it and the thinking text is left out of the response. That suits a surface that shows answers alone, as long as their quality and cost meet the team's needs.